# Questions members ask about sharing and deleting chats in unified Claude

These answers apply to Claude Team organizations using the unified Claude experience (Chat and Cowork unified), where a chat can move into an Anthropic-managed cloud session to run code or work with files.

**Why can't I share a chat in which Claude ran code?**
Once a chat has used its cloud environment, two settings in Organization settings > Data and privacy must both be on for it to be shared: Share chats and Share cloud sessions. One alone is not enough.

**How long does a conversation last?**
It is kept until you delete it. A conversation inside a project is deleted along with the project when the user deletes that project, and the project's memory goes with it.

**What disappears when I delete a chat?**
The cloud sessions that Claude started within that chat are deleted as well, transcripts included.

**What stays?**
Deleting a chat leaves three things in place: Cowork cloud sessions you started directly, scheduled tasks and their runs, and Cowork history on your computer.

**Is there an exception?**
Yes. If you continued a Cowork task in a chat, deleting the chat can also delete that task.

**Is deletion immediate and complete?**
Deletion finishes in the background. Anthropic may retain content that its trust and safety systems flagged, or content that the law requires it to keep.